Giving Claude tools in a beta Claude API call from C# means setting `Tools` on the `MessageCreateParams` from `Anthropic.Models.Beta.Messages`. The outline below uses `<beta-flag>`, `BetaSomeTool` and `...` as stand-ins for the real flag, tool type and values.

```csharp
var response = await client.Beta.Messages.Create(new MessageCreateParams
{
    Model = "claude-opus-5-6",
    MaxTokens = 4096,
    Betas = ["<beta-flag>"],
    Messages = [ new BetaUserMessageParam { Content = "..." } ],
    Tools = new BetaToolUnion[] { new BetaSomeTool { ... } },
});
```

The Anthropic C# SDK takes these tool objects as an array of `BetaToolUnion`.